Whether a developer has to ask Claude Platform to reuse repeated prompt prefixes depends on the product. Sessions in Managed Agents get this behavior without opting in, since prompt caching there is always on (and in beta). Direct requests to the Messages API need an explicit opt-in. The field for that is `cache_control`, and it has two possible positions: the top level of the request body, as in `"cache_control": {"type": "ephemeral"}`, which is called automatic caching, or individual content blocks, where it marks explicit cache breakpoints.